The build for a weather-briefing service used by sailing clubs has two stages: one analyzes the Python code without running it, and the other runs the tests. Since this morning's modest bump of the Claude library, the first stage reports errors while every test passes.

This pattern matches an exception in the versioning policy of the Anthropic Python SDK. The package generally follows SemVer (semantic versioning) conventions, but a minor version may include backward-incompatible changes that only affect static types, meaning the annotations that a type checker reads. The exception has a condition: the change touches types alone and does not break runtime behavior. That explains how the briefings can keep generating correctly while the analysis stage complains. The developer can read the reported lines and adjust the service's own annotations to agree with the types in the installed `anthropic` release.